Having an active Azure subscription and being able to open the Foundry portal (https://ai.azure.com/) is not the whole setup for calling Claude in Microsoft Foundry. The developer also needs a role for the Foundry resource, granted through Azure role-based access control (RBAC); Cognitive Services User and Foundry User are roles that qualify. Installing command-line tooling from Azure is not required. Developers who want Microsoft Entra ID tokens from a terminal can run `az account get-access-token`, a command of the optional Azure CLI.